Web fetch, which retrieves full content from webpages and PDFs, supports these Opus, Sonnet and Haiku model IDs on Claude Platform:

- Opus: `claude-opus-5-6`, `claude-opus-5-5`, `claude-opus-5`, `claude-opus-4-8`, `claude-opus-4-7`, `claude-opus-4-6`, `claude-opus-4-5-20251101`
- Sonnet: `claude-sonnet-5-6`, `claude-sonnet-5-5`, `claude-sonnet-5`, `claude-sonnet-4-6`
- Haiku: `claude-haiku-5-5`, `claude-haiku-4-5-20251001`

Dynamic filtering, where Claude trims fetched content with code, is narrower among these models: it is available with Claude 4.6 and later.